**Q: How do I turn on adaptive thinking and choose how hard Claude works in a Python request? And can I send identical settings when I swap in Haiku?**

In the Anthropic Python SDK, set `thinking={"type": "adaptive"}` and `output_config={"effort": "high"}` on the Messages request. Don't reuse them for Haiku: the Claude Cookbook guide "Cost Optimization on the Claude API" (August 9, 2026) omits both, noting that Haiku takes neither thinking nor effort. Its code adds them conditionally. Here `HAIKU` is a constant holding the Haiku model ID:

```python
extra = {}
if model != HAIKU:
    extra |= {"thinking": {"type": "adaptive"}, "output_config": {"effort": "high"}}

r = client.messages.create(
    model=model,
    max_tokens=4096,
    messages=messages,
    **extra,
)
```